Working on several branches of one repository at the same time does not require several object stores. Each checkout can be a plain directory holding its own branch while all of them draw on one shared `.git` object store. These directories are linked worktrees, and "The Claude Code guide for startups" of August 20, 2026 depicts three simultaneous checkouts of this kind, sharing the store inside a repository named `acme-web`, under its "Build for rebuilding" rule.